# Five wrong assumptions about Claude's refusal fallback middleware

Several Claude SDKs offer beta middleware that resends a refused request to other models from a list you supply. Developers often misjudge it in these ways.

**"It retries whatever goes wrong."** The only trigger is a response with `stop_reason: "refusal"`, and the refusal's category makes no difference. If the first request fails with an error, your code receives that error just as it would with no middleware installed.

**"I can also set `fallbacks` on the request for extra safety."** The two don't mix. With the middleware in place, a request carrying the `fallbacks` parameter raises an SDK error and never leaves the client. Give the entries to the middleware instead: its list uses the same entry shape, is tried in order, and switches the middleware off when empty.

**"My thinking setting carries over."** It usually does, but `thinking: {"type": "between_tools"}` goes to the fallback model as `disabled` unless the entry's own `thinking` applies. A request with no `thinking` at all takes the fallback model's default, and on Claude Opus 4.8 that default is no thinking. Put `{"type": "adaptive"}` on the request if you want thinking to continue.

**"A bad credit token breaks the retry."** A refusal can come with a credit token, which the retry sends along. It is sent with `mode: "best_effort"`, so the retry goes ahead even when the token fails.

**"Once it's installed, I never see a refusal."** On non-streaming calls, every refusal is retried, token or no token, but the list is finite. After the final entry also refuses, that last refusal is handed to you unchanged, so your code still needs to check `stop_reason`.